Marek builds a capacity dashboard in Go for a customer support company. He wants one panel that shows the traffic ceilings for the whole Anthropic organization, and a colleague asks whether the panel could also have an edit button.

The read side is available in the Anthropic Go SDK as `client.Organization.RateLimits.List`. It takes a context and an `anthropic.OrganizationRateLimitListParams` query, calls GET /v1/organizations/rate_limits, and returns `(*pagination.PageCursor[anthropic.OrganizationRateLimit], error)`. The edit button has nothing to call on this service, because `List` is the only method on `client.Organization.RateLimits`. Rate limits for a single workspace are different: `client.Organization.Workspaces.RateLimits` offers `Update` as well as `List`.

```go
limits, err := client.Organization.RateLimits.List(ctx, anthropic.OrganizationRateLimitListParams{})
if err != nil {
	return err
}
```